A senior developer who reviews his team's Fastly changes keeps flagging the same kinds of mistake in code drafted with a coding agent, including outdated syntax and a header set in the wrong place. He is looking for a way to reduce them before review.

The skills in the Fastly Agent Toolkit, a plugin made by Fastly for the Claude plugin marketplace, are aimed at such errors. Every one of the six skills provides curated reference documentation, and the agent consults it when working on Fastly projects. According to Fastly's listing, this helps the agent avoid common pitfalls such as VCL scope violations, incorrect `Vary` header placement, missing `local_server` configuration and deprecated syntax. The team installs the skills that match its workflow, and they activate automatically based on context.